**Someone on my team insists that spinning up an extra workspace for EFS means rotating all our current API keys. True?**

That's mistaken. On Claude Platform, creating a new workspace has no effect on the workspaces you already have or on their Developer API keys; they stay as they are.

This matters because a separate workspace is how you run Enterprise Frontier Safeguards (EFS, in beta) for just part of your traffic. EFS applies to every request to every model in a workspace once it takes effect there, so you add a workspace for the EFS traffic and leave the rest in place. Since the key or workspace ID sent with a request picks its workspace, only the traffic you point at the new workspace moves.